Teams on Claude Platform on AWS that want an enrollment link for an end customer's user profile without writing the HTTP request can use an SDK method or a CLI command. From a terminal, the command is:

```
ant beta:user-profiles create-enrollment-url
```

In code, Go uses `client.Beta.UserProfiles.NewEnrollmentURL()`, C# uses `client.Beta.UserProfiles.CreateEnrollmentUrl()`, and Java uses `client.beta().userProfiles().createEnrollmentUrl()`. Python has `client.beta.user_profiles.create_enrollment_url()`, TypeScript has `client.beta.userProfiles.createEnrollmentURL()`, PHP has `$client->beta->userProfiles->createEnrollmentURL()`, and Rust has `client.beta().user_profiles().create_enrollment_url()`. All of them sit in the beta namespace.